Two disclosures land on a paralegal's desk at a camera maker. One improves the feature customers buy the camera for, and the other tweaks a settings menu. He needs a principled way to rank them before the attorney's review.

In the ip-legal plugin of Anthropic's claude-for-legal repository, the `/ip-legal:invention-intake` skill draws this line in its strategic-value screen. Core technology is part of the product's differentiation, and it is worth more. Peripheral technology is incidental to a side feature. The screen also checks whether the technology area appears on the company's list of tech areas of interest in the practice profile, the plugin's record of how that company's IP practice works. When the area is missing from the list, the result is often a decline regardless of doctrine, so a disclosure can clear the legal screens and still be turned down.